**Handover memo: the Terraform side of our EFS setup**

To the engineer taking over infrastructure: we offer Enterprise Frontier Safeguards (EFS) to our end customers on Claude Models on Google Cloud (Google managed). EFS is in beta (Google Cloud says Preview) and stores retained prompts and responses in our Cloud Storage bucket. Two Terraform files matter for the jobs ahead.

**`main.tf` is where a new bucket starts.** Leave the existing module block in place. A replacement bucket gets a second module block and a second output, under new names, followed by another run of the Terraform commands. Don't begin until every open Safety Case on the current bucket has a response and has closed; these are the cases raised when automated review finds possible misuse. After Terraform runs, set up the new bucket's notifications, then sign in as an admin and save the bucket. The old bucket has to keep working until it expires, so don't tear it down during cleanup.

**`cms-setup/accounts.tf` in the Terraform module lists the EFS service accounts.** The same accounts appear in the commands that link a project and give access to the key. A VPC Service Controls perimeter must allow them.

**Key replacement.** Create another encryption key and save it just as you would save a new bucket. Keep the earlier key working until it expires. Anthropic still needs both an old key and an old bucket for the data already stored.

**Organization controls.** VPC Service Controls and domain-restricted sharing can each block EFS setup. If either one is in use where you are setting up, talk to our Anthropic account team first. The Google Cloud account team can help too.